Having to decide between Chat for questions and Cowork for work in folders marks an earlier version of Claude Desktop for Claude for Government users. The newer home screen drops that decision and offers one message box where the user simply types a request. That one-box layout is what Claude Desktop shows in version 4 or later.